**Q: I flipped the usage credits toggle on my Claude Max plan, so I'm covered and it'll just bill my card as I go, correct?**

There's one more step. Enabling usage credits on a paid Claude plan (Pro, Max, or Ultra) doesn't fund them. You need to purchase credits to cover usage beyond your plan's limits. In Settings > Usage, click "Buy usage credits," choose the amount you want, and click "Continue." The expiration date for that purchase is shown before you confirm, so check it at that point. If you'd like later purchases to happen automatically, enable auto-reload, which buys more when your balance falls below a threshold you set. Auto-reload is only available on the web.